**What can Windsor.ai for Paid Media create or switch on and off in Google Ads?**

On the creation side, this Claude marketplace plugin can make Search campaigns, ad groups, responsive search ads, sitelinks and callouts, and it can build Customer Match lists. For existing items, it can pause or enable campaigns, ad groups and ads. Keywords can be added, paused or removed, while negative keywords (terms excluded from triggering ads) can be added or removed. Its listing says that Claude asks for your confirmation on each change, and that new campaigns and ads begin paused or as drafts.